**Which connectors qualify for Continue with Claude**

A connector that asks people in Claude to pick a region or type a server URL before it connects doesn't meet the requirements for the beta sign-up flow behind **Continue with Claude**, which allows no form at that stage. The flow is also limited to remote connectors. On the connector's listing, the value to check is **Authentication requirement**, which has to be set to **Always required**.